A dashboard that repeatedly lists and retrieves Claude Managed Agents resources has a budget of 1,200 requests per minute to work within, and that budget belongs to the whole organization rather than to the dashboard alone. Stream calls fall in the same category. This is the Managed Agents read endpoint rate limit. Claude Platform applies it separately from the Messages API rate limits on requests, input tokens, and output tokens per minute.